**Worked example: a short-lived personal key for the Claude API**

Marco has the organization user role and is a Workspace Limited Developer in a workspace named Prototypes. He wants a Developer API key, a secret sent with each request to Claude, for a week of experiments with a tool on his own machine.

He opens the API keys page of the Claude Console (`platform.claude.com/keys/api-keys`) and clicks **Create key**. The dialog first suggests other ways to connect, so he clicks **Somewhere else**. He sets **Scope** to Prototypes. This route is open to organization users in any workspace where they are Workspace Developer, Workspace Limited Developer, or Workspace Admin.

For **Linked account** he selects himself, which makes the key a personal key. Selecting a service account there is what produces a service account key, and **Not linked** produces a legacy workspace key.

Expiration comes next. The usual choices are presets of 3 hours, 1 day, 7 days, or 30 days, a custom date and time, and **Never** for keys stored in a secrets manager and rotated by their owner. Marco's organization enforces a maximum expiration policy, so **Never** is absent from his dialog and neither presets nor custom dates can exceed the maximum. The 7-day preset is within it, and he picks that, knowing that the choice is final once the key exists.

The finished key works only in Prototypes. Because its scope is a single workspace, it would also stop before the week ends if Marco lost access to Prototypes or if the workspace were archived.